**`DATE_OUTPUT_FORMAT`, `TIME_OUTPUT_FORMAT` and `TIMESTAMP_*_OUTPUT_FORMAT` in the Snowflake SQL API v2**

These session parameters, which take the account default unless set in a request's `parameters` object, control formatting only when a date, time or timestamp is cast to a string. They do not change the raw encoding of values in the response's `data[]` array, where result rows are returned. This limit is stated in the Snowflake reference of the snowflake-api skill in Anthropic's claude-tag-plugins repository.